A clean run with no error message does not prove that a configuration survived an upgrade. When a value has become an object, comparing it with a string raises nothing, yet it can cause Terraform to create, change, or destroy resources. Only assigning a string to such a value halts `terraform plan`. These two outcomes describe the breaking changes in the release of Anthropic's Terraform provider noted on December 15, 2026, in which some arguments and attributes became objects. Its changelog lists them and the steps to take.